Only content that real requests will also send is worth caching ahead of time, and the filler user turn of a warm-up call is not such content. That turn (any non-whitespace text, read in prefill, never answered) must carry no marker, and top-level automatic caching is ruled out because it ties the entry to the filler. In a `max_tokens: 0` pre-warm on the Claude API, the `cache_control` breakpoint sits on the final block in common: the tool definitions or the system prompt.

```python
system=[{"type": "text", "text": SYSTEM_PROMPT,
         "cache_control": {"type": "ephemeral"}}],
messages=[{"role": "user", "content": "warmup"}],  # no marker here
```